Group access to a shared Claude project (beta, Enterprise plans, classic projects) is bounded by the organization that the project belongs to. A group can span child organizations, but the project stays scoped to its own, so only group members who are also members of that organization get access. Group visibility is a separate matter: it controls who can find a group in the picker, not who can reach a project that's already shared. After sharing, every group member can open the project even if the group isn't visible to their organization.